**Letting one Bedrock agent orchestrate others**

When a session's primary thread should hand out work by spawning further session threads, each running an agent picked from a roster, Claude Managed Agents on Amazon Bedrock uses the coordinator topology. The roster is the `agents` array. No other topology is available on Amazon Bedrock: a different type produces a 400 error. To set it up, send `multiagent` with `type: "coordinator"` in the beta `POST /anthropic/v1/agents` body:

```json
{"multiagent": {"type": "coordinator", "agents": ["<agent ID>", {"type": "self"}]}}
```